With the Capital Group plugin for Claude, users can both view and download Capital Group's client-ready charts. The plugin's Claude Marketplace listing presents the charts as a way to power the user's storytelling and to help clients make better investment decisions. Using the plugin requires a Capital Group Capital Ideas Pro account.